**Helm or Docker Compose for an MCP tunnel? And does anything really have to run on our side, or is the Console setup enough?**

Something has to run on your side. An MCP tunnel on Claude Platform (research preview) that exists only in the Claude Console moves no traffic. Traffic flows once the tunnel stack is running inside your network and has dialed in with the tunnel token. The tunnel also needs a registered CA certificate.

Pick by where the stack will run. Helm deploys it on a Kubernetes cluster, and Docker Compose runs it on a single host. Credential handling doesn't decide the choice, since each supports both the programmatic-access flow, where the stack fetches the token itself, and the manual flow, where you supply it as a secret.